Jun, a game developer, wants Claude to go through the asset files on his workstation every weekday. While filling in the **New scheduled task** dialog in Claude Code Desktop he picked a repository, and now the switch that should keep the job on his machine won't turn on.

The switch is **Only on this computer**, found under **Advanced settings** on the **General** tab. With it on, the task runs on Jun's machine in a local folder. It can be unavailable when the task has a repository, a GitHub event trigger or an API trigger, because those make the task a cloud scheduled task, which has no access to local files.

Jun clears the repository, along with any GitHub event or API trigger. He can then turn on the switch and select his assets directory in the **Local folder** row.